**Q: Does `claude ultrareview` comment on my pull request automatically? I'd like that, but nothing showed up.**

It doesn't by default, because `--no-post` is the default for Claude Code's `claude ultrareview` subcommand (ultrareview is a research-preview cloud code review). Add `--post` to publish the finished findings to the pull request as one plain comment from your own GitHub account:

```bash
claude ultrareview 1234 --post
```

The flag works only when the target is a `github.com` pull request. On other targets, Claude Code ignores it and tells you so. If you pass both `--post` and `--no-post`, nothing is posted. Both flags require Claude Code v2.1.227 or later.